**Q: Copying our workflow guides into the Skills API after every edit is getting tedious. Can a Claude Managed Agents session pull them straight from version control?**

Yes. Claude Managed Agents (beta) can load skills, which are folders of reusable instructions built around a `SKILL.md` file, from a GitHub repository. Mount the repository on the session as a `github_repository` resource. At session start, the platform scans the root `.claude/skills` directory and makes every skill it finds available to the agent, with no upload and no entry in the agent's `skills` array.

These skills load without a review step, so mount only repositories you trust. Discovery runs in cloud sandboxes. On Amazon Bedrock, agents get skills from folders instead, without the Skills API or a GitHub repository.